One question helps in picking an architecture for a Claude application: can the steps be pictured before the application runs? If the developer can already see how one step flows into the next, Claude does not have to work out a plan for itself, as it would in an agent. The steps can instead be written as a predefined series of Claude calls, which is a workflow.